Thirty call sites, scattered across a warehouse-picking assistant, each need to say which retailer a Claude request belongs to. Tomasz has been editing them by hand and keeps second-guessing whether the identifier belongs in a header or in the body for his cloud provider.

What he is adding are user profiles, the Claude Platform feature that attributes requests to end customers. Claude Code can do the editing through its `/claude-api user-profiles` subcommand, which adds user profiles to existing code and places each user profile ID where the cloud platform expects it. On Amazon Bedrock, for example, that location is the request body.

The subcommand stops at code. It does not link accounts, projects, or organizations, so if Tomasz's platform requires a link, such as tying each AWS account that sends IDs on Amazon Bedrock to the organization that creates the profiles, he still arranges that himself.